A graduate student, Kenji, submitted a batch of interview transcripts to Claude for thematic coding before lunch. When he returns, his advisor has emailed a revised codebook. The job is partly done, and Kenji assumes that it is too late to stop something that has already started.

It is not too late. In the Claude Message Batches API, a Message Batch can be canceled at any point before its processing ends, including while it is well underway. The end of processing is the cutoff. Kenji sends `POST /v1/messages/batches/{message_batch_id}/cancel` with his batch's ID in place of `message_batch_id`.

He should not expect every remaining request to stop. The system may finish in-progress requests that are non-interruptible, and the `request_counts` object on the batch reports how many requests were actually canceled.